# Time limits and long-running work in Claude Code 2.1.260

Long jobs in a coding agent can fail when a timer expires before the work is done. Claude Code 2.1.260, released on September 3, 2026, changed four places where this could happen.

The first change concerned subagents, the helper agents that a main session starts. Background commands started by a subagent had been subject to a one-hour time limit. The release removed that limit, so those commands ran until they exited or were stopped, which matched the behavior of the main session.

Cloud reviews received a longer wait rather than an unlimited one. Both the `/ultrareview` slash command and the `claude ultrareview` command had waited 30 minutes for a long-running cloud review. Version 2.1.260 extended the wait to up to 45 minutes.

A third timer affected compaction, the step that shrinks a conversation as it approaches the context limit. For 1M-context models, the release improved auto-compact so that Opus and Fable sessions compacted shortly before the 1M-token limit. Recovery compaction on very large contexts also stopped timing out at 10 minutes.

The fourth change altered what happens to some sessions under the self-hosted runner's `--kill-session-after-min` flag. Previously, a session that was only waiting on its user was killed and reported as a failure. After the change, the runner released such a session instead. The session was paused and could resume on the next message.

| Area | Before 2.1.260 | In 2.1.260 |
|---|---|---|
| Subagent background commands | One-hour limit | Run until exit or stop |
| `/ultrareview` wait | 30 minutes | Up to 45 minutes |
| Recovery compaction | Timed out at 10 minutes | No longer timed out at 10 minutes |
| Runner session waiting on its user | Killed, failure reported | Released, resumable |